**A product photo and its spec sheet in one request**

Suppose a shopping assistant on the Claude Messages API retrieves a spec sheet along with a product photo and wants Claude to see both. The written specifications can go in as citable text, but the photo cannot be embedded with them, since the citable container takes no images or other media. The photo travels as a separate image block in the same user message. The text-only container here is the `search_result` block. This side-by-side layout works in user messages and not within a `tool_result` that holds search results.